Elise, a management consultant, belongs to two Claude organizations. Her colleagues get replies from the AI assistant in Slack channels, but her direct messages and the app's Home tab both say "Claude in Slack is not available for your organization".

Claude Tag, which brings Claude into Slack, shows this message when a restricted compliance configuration, such as Zero Data Retention (ZDR), blocks it. In a DM or on Claude's Home tab, the message is about the organization that the user's own Claude account is connected to. If Elise's other organization has no restricted compliance configuration, she can switch to it:

1. Click **Disconnect** on Claude's Home tab in Slack.
2. Reconnect with the other organization active.

If the restricted organization is the one she intends to use, no setting lifts the restriction, and questions about its compliance configuration go to the account team.